**Q: Once my project has been scored, what does the rest of the bio-research plugin's impact write-up help me with?**

Page 2 of the Impact Assessment Document, the deliverable of the Optimization Function Selection skill in Anthropic's bio-research plugin, turns to communication and alignment. Value system alignment records what drives you (discovery, enabling, problem-solving or building), your definition of success, whose approval matters and why, and how the project fits your values. Potential mismatches to avoid come next, each with a scenario for when it might happen and a prevention describing how to frame the work. The communication strategy then covers four audiences or formats: talks, papers, grants and mentors, including exact language for a talk's opening and the exact alignment question to ask a mentor.